**My Claude scheduled task runs before I'm awake. What happens if it needs my OK to use Salesforce? I assumed it always pauses until I reply.**

Pausing is only one of two possible outcomes. A connector gives Claude access to a tool your team uses, such as your calendar, email or CRM. If a connector tool needs your approval during a scheduled task run, the run may wait for your answer, or it may finish without using that tool. A completed run therefore doesn't prove that every tool was used, so look at the sources named in the result. Scheduled tasks have their own approval mode, so open the task after you create it and check how it's set.